On a Friday evening, a solar installer's developer spots a wrong panel rating in the quoting add-on that field staff use with Claude. The add-on comes from a GitLab repository, but pushing a corrected archive straight to Claude looks faster than opening a merge request.

That shortcut is closed. In a Claude Enterprise organization, plugins live in containers called marketplaces, and a marketplace whose source is `github`, `gitlab` or `public_git` is synchronized from a Git repository. Nothing can be uploaded to such a marketplace, and the Plugins API cannot delete its plugins either. The next synchronization would undo either change.

The fix belongs in the repository, so the developer corrects the rating there. Removing the plugin would also be a repository change. A script can look up the marketplace first with `GET /v1/organizations/plugin_marketplaces/{marketplace_id}`; uploads go only to marketplaces whose source is `manual`.